**Ticket says "add streaming to the Claude support chat." How should I split it into subtasks?**

Split it into four, in this order:

1. Call Claude through the Anthropic Streaming API so that responses arrive as a stream.
2. Prepare the front end to handle text that comes in as chunks, meaning partial pieces of the reply.
3. Render every chunk as it arrives, which simulates real-time typing.
4. Add a mechanism that saves the full response, so a user who navigates away can view it after returning.

Only the first subtask concerns the call to Claude. The second and third are user interface work, and the fourth is about persistence. All four belong to implementing streaming in a Claude support chatbot, so keep the ticket open until the complete reply is saved as well as displayed.